**Can I share my Claude plugin while the security scan is still going?**

*I uploaded a plugin a moment ago, and our organization scans plugins. I figured the scan only matters if it finds something bad.*

It matters before that point too. On a Team or Enterprise plan, a plugin that hasn't passed your organization's security scan can't be shared with other members. Three situations count as not having passed: the scan is still running, the scan has blocked the plugin, or the scan can't finish. In any of them, **Share** is either missing from your plugin or only copies a link, so you can't add people by name or email address.